Sometimes a Go program calling the Claude API has to run with one particular key that the code itself supplies. The Anthropic Go SDK normally resolves credentials from `ANTHROPIC_API_KEY`, `ANTHROPIC_AUTH_TOKEN` or an `ant auth login` profile, and hardcoding a key is discouraged. For the narrower case where injecting a specific key is necessary, and only for that case, hand the key to the client constructor through the `option` package's `WithAPIKey` function:

```go
client := anthropic.NewClient(option.WithAPIKey("your-api-key"))
```